For a year, a pet-adoption matchmaker on Claude Opus 4.7 has rewritten earlier messages freely with no complaints. The developer wants to know when that habit becomes a risk for chats moved to Claude Opus 5.6.

The habit went unnoticed because the prefix check doesn't run on Claude Opus 5, 4.8, 4.7, 4.6, 4.5, 4.1, or Claude Sonnet 5. In that check, the Claude API confirms that the `system` prompt, `tools`, and messages before a returned `thinking` block haven't changed.

For a conversation coming from one of those models, an edit can fail the check only if the conversation already has blocks from a model with preserved thinking, such as Claude Opus 5.6. Since thinking is on for every Claude Opus 5.6 request, any reply after the switch can add such blocks. The matchmaker's code should replace its edits with append-only patterns as part of the migration.